### Setting a first-byte timeout with fallback enabled

*Our proxy kills connections that stay silent too long. We tuned it for a single model call. Does turning on `fallbacks` change how long the first byte can take?*

It can. Server-side fallback, a beta on the Messages API, runs the retry inside the same call. When the requested model refuses before writing any output, the time to first byte includes that declined attempt, so the silent period covers the first model's refusal as well as the fallback model's start.

Leave headroom in the timeout for that case. Follow-up turns may be spared: for about 1 hour, sticky routing can send later requests in the same conversation directly to the fallback model, skipping an attempt that's likely to be declined.